Pensive gives instructors a view of how student groups are working. "Pensive allows instructors to see each group's activity and where they're getting stuck," said co-founder Yoonseok Yang. "This enables targeted intervention exactly where students need assistance." Anthropic's case study on the Claude-powered AI teaching assistant adds that this visibility helps instructors identify struggling students who might otherwise remain silent.